# Briefing for managers: what a quote-build price rests on

Managers who oversee estimators using Anthropic's Claude for Manufacturing plugin receive their evidence from the quote-build skill, which prices make-to-order jobs.

**The basis is written down.** The internal cost-basis sheet holds the whole buildup with each source cited, the comparable prior jobs and how they differ, the margin applied and all assumptions. It is meant to let the estimator defend a price without working it out again. Its figures block, which never appears in the customer quote, gives the filter or arithmetic behind each extended figure and each count of orders, lines and comparables.

**A thin basis is declared.** Claude is told to say so when a new part has no comparable, and to flag a quantity far beyond anything the plant has run. In the skill's words, "A price at 50,000 derived from experience at 500 is not a quote." When a required rate is missing, Claude names it and the lines it blocks, and no total or unit price appears by any route.

**Concessions leave a trail.** A customer counter leads to a revision of the existing quote with a record of what changed and why, which avoids multiple circulating versions and unrecorded concessions.

**Documents are visible.** Each one is printed in full in the reply. A Word or Excel copy (never `.txt`) is an addition only. Hand-offs to other skills are saved and summarised instead of pasted as raw YAML, and Claude asks for the approver's name and does not read it from the account.

**Reporting follows what was sent.** Chain 1, the quoting sequence, closes with the Sales command-center page: commercial performance for the period, with the intake record and quote carried by reference. The user places it, no system is written to, and the customer-facing version omits margin.